**Q: I saw that Claude has a built-in text editor tool. Does that mean Claude can just edit my files with no code from me?**

No, you still write code. The Text Editor Tool is a built-in Claude tool that provides file system access and text editing abilities, so Claude can work with files and directories the way a software engineer would. "Built-in" covers only the JSON schema, which is the description of the tool and its inputs. Claude already knows that schema and knows how to ask for file operations. The code that actually opens, changes or creates files on your system is yours to supply. When Claude requests an operation, your application carries it out and sends back the result.